"Will I have to click through every slide looking for mistakes?" asked a fundraising coordinator at an animal shelter. She had used automated slide tools before and had ended up presenting pages that looked broken on screen.

Her question bears on one claim in the Claude marketplace listing for the Beautiful.ai plugin, which builds and edits presentations with the user in the chat. The listing says of the plugin: "It checks how each slide renders and fixes what looks wrong." Rendering means how a slide actually appears when it is displayed. According to the listing, the check covers each slide in the deck, and the plugin makes the correction as well as finding the problem. For the coordinator's donor presentation, the listing's claim is that the plugin handles this visual check along with building and editing the slides.